The `domain` of an `anthropic_beta_tunnel`, the Anthropic Terraform provider's resource for an MCP tunnel into a private network, decides which traffic the tunnel carries. Any MCP server URL whose host is a subdomain of that `domain` is routed through the tunnel. Creating the tunnel is not enough on its own, though. It refuses MCP traffic until it has a certificate, which is managed by the separate `anthropic_beta_tunnel_certificate` resource.